Two add-ons on Ingrid's machine will both react when Claude uses a tool in Claude Code: one from her team and one she is writing now. She wants hers to do its small job without cutting out the other add-on or stopping the tool.

In a Claude Code mod, a plugin whose code handles events through functions called hooks, the third argument solves this. That argument, `next`, is a function that passes the event on to the other mods and then to Claude Code's own behavior, and returns the result. Ingrid does her work first and then hands the event `e` onward:

```javascript
let calls = 0

export function register(on) {
  on('tool.call', async ($, e, next) => {
    calls += 1
    return next(e)
  })
}
```

Because the hook returns `next(e)`, the event reaches the other mods and the tool runs as usual. Mods need Claude Code v2.1.287 or later.